A translation agency wants project managers to see how much each agent job has consumed so far. The developer has been estimating this by counting characters in the replies.

Claude Managed Agents (beta) provides the figures in the `session.usage` event. It is a snapshot of the session's cumulative usage and tracked list cost, and it carries the session's usage totals. If the session has a budget, the event carries that too, so spending and the budget can be displayed side by side. A Managed Agents budget's amount is in cents: "500" means $5.

Because each snapshot is cumulative, the display should replace the previous numbers with the latest ones. Adding snapshots together would count the same usage more than once. The code should also allow for sessions that have no budget.